**Q: Putting a `=?base64?` marker inside an MCP header value feels hacky to me. Why did that design win?**

It protects the main use case. SEP-2243, the Model Context Protocol proposal for Streamable HTTP headers (created 2026-02-04, now Final), wanted intermediaries such as load balancers to route on simple tool parameter values mirrored into `Mcp-Param-{Name}` headers. Region names and tenant IDs are plain ASCII, never trigger encoding, and stay human-readable, so no decoding is needed. Each parameter also keeps a single header name.

The SEP admitted two costs of this sentinel wrapping. Every reader has to check for the prefix, and the marker could in theory collide with a literal value. It judged that collision risk negligible, since `=?base64?...?=` is an unlikely thing for a real parameter to contain.